**Q: We send big product photos, and they've become a lot more token-hungry since we left Claude Opus 4.5 for Claude Opus 5.6. We didn't change anything. What happened?**

High-resolution image support took effect, and it's automatic on Claude Opus 5.6. Compared with Claude Opus 4.6, 4.5 and 4.1, the limit on an image's long edge rises from 1,568 to 2,576 pixels, and the limit on visual tokens rises from 1,568 to 4,784. As a result, a full-resolution image can use about three times as many tokens.

If your task doesn't need the extra detail, downsample the photos before you send them. Should your code also rescale point or bounding-box coordinates, update it to the higher limits.